**Q: I picked the two-minute option when I set up the corporate-legal plugin. I'm assuming I can still do the longer version later without having missed my chance?**

Yes. The cold-start interview in Anthropic's corporate-legal plugin lets you upgrade at any time:

```
/corporate-legal:cold-start-interview --full
```

The full setup is described as taking 15 minutes. It adds your real materiality thresholds in place of the working defaults, along with your house consent and minutes formats, which it takes from seed documents (examples of your own work that you share during setup). It also collects your entity list and compliance cadence, your deal-team briefing cadence and your escalation matrix.